**Q: Is the daily digest from Asana's At-Risk Renewal agent just a read-only report for the Chief Customer Officer?**

No on both counts. At-Risk Renewal, the AI agent that summarizes Asana's at-risk renewal tasks, runs a global view first and then cuts by region. Each morning it pushes the digest automatically to the Chief Customer Officer, the Chief Revenue Officer and every regional customer success leader. Anthropic's September 29, 2026 article on Asana explains that the digest lands in a shared space, so those leaders can ask follow-up questions, such as what the leading indicators were behind a particular account's churn forecast. They can also coach the agent to remember things for the next run, so the report improves each morning.